A forecast report must not sound surer than its underlying material. Several constraints support that aim: derived numbers appear as ranges instead of points, and each headline claim is marked with an H/M/L confidence level together with its load-bearing assumption. Words of certainty, namely "will", "cannot" and "unreachable", are kept off estimates and off evidence of medium or low confidence. Together these make up the calibration rule in the report style guide of Anthropic's Clinical Trial Forecast skill (anthropics/life-sciences repository).